Four headings make up the executive summary that closes an eval hill-climb on a Claude-powered app: **Recommended change**, then **Versus baseline**, then **Why trust this**, and finally **What else was tried**. The summary does not open the document, because the status table keeps the top position that it held during the loop, now in its final state. Table and summary together form the last rewrite of `narrative.md` in a `/claude-api hillclimb` run.